**The `Anthropic` LLM class in LlamaIndex**

`Anthropic`, imported from `llama_index.llms.anthropic`, is the Python class that lets LlamaIndex use Claude as its LLM. The Claude Cookbook's SubQuestionQueryEngine recipe, published March 1, 2024, creates an instance with a single argument, `model="claude-opus-5-5"`, the identifier for Claude Opus 5.5. The resulting object is stored in a variable called `llm`.

```python
from llama_index.llms.anthropic import Anthropic
llm = Anthropic(model="claude-opus-5-5")
```